The README of the anthropics/skills repository carries a disclaimer in bold: "These skills are provided for demonstration and educational purposes only." It goes on to say that, while some of the capabilities may be available in Claude, the implementations and behaviors a user receives from Claude may differ from what the skills show. The skills are meant to illustrate patterns and possibilities, and Anthropic advises always testing them thoroughly in one's own environment before relying on them for critical tasks.